**Q: The product manager dropped the feature, but its Claude batch is still running. Rust SDK. Can I stop it, and what do I need?**

Yes, and the batch's id is the only argument. The Message Batches handle in the Anthropic Rust SDK has a `cancel` method:

```rust
let batches = client.messages().batches();
batches.cancel(&batch.id).await?;
```

Here `batch` is the object that `batches.create(requests).await?` returned at submission. It is the same id that you pass to `retrieve` and `results`. If you read results later, remember that a canceled request is neither `MessageBatchResult::Succeeded` nor `MessageBatchResult::Errored`. Your match needs a final arm for it, for example one that prints `other.kind()`.